# Review Questions: Claude Model Prices, Cache Reads and Batch Output

**What does prompt caching cost on Claude Opus 4.5?**
Prompt caching saves part of a prompt for cheaper reuse. Writing to the cache costs $6.25 per million tokens (MTok) for the 5-minute option and $10 / MTok for the 1-hour option. Reading costs $0.50 / MTok, one tenth of the $5 base input price.

**Can a cost script multiply input price by 0.10 for every model's cache reads?**
No, because the rate depends on the model. Claude Fable 5.2, Claude Mythos 5.2, Claude Fable 5.1 and Claude Mythos 5.1 charge 2.5%. Claude Opus 5.6, Claude Opus 5.5, Claude Sonnet 5.6 and Claude Sonnet 5.5 charge 5%. The 10% rate covers other models, such as Claude Opus 4.5.

**What are the base prices and knowledge cutoffs of the current lineup?**
Input and output cost $8 and $40 per MTok on Claude Fable 5.2, $4 and $20 on Claude Opus 5.6, $2 and $10 on Claude Sonnet 5.6, and from $0.10 and $0.50 on Claude Haiku 5.5. Knowledge is most reliable through October 2026 for Claude Opus 5.6 and Claude Sonnet 5.6, and through June 2026 for Claude Fable 5.2 and Claude Haiku 5.5.

**How do cache reads on Claude Fable 5.2 and Claude Opus 5.6 compare?**
They are equal at $0.20 / MTok: 2.5% of $8 and 5% of $4. Claude Sonnet 5.6 comes to $0.10 / MTok.

**Which models can produce up to 300k output tokens?**
On the Message Batches API with the `output-300k-2026-03-24` beta header, the supported models are Claude Opus 4.6, Claude Opus 4.7, Claude Opus 4.8, Claude Opus 5, Claude Opus 5.5, Claude Sonnet 4.6, Claude Sonnet 5, Claude Sonnet 5.5 and Claude Haiku 5.5. The list omits Claude Opus 4.5.